Which machine carries out a bash command or a file write for an agent in Claude Managed Agents? The answer follows from the environment type. If Anthropic executes the command on the session's container, the environment is `cloud`. If a worker belonging to the developer provides the tool and executes it, the environment is `self_hosted`. This split covers the file and bash tools of `agent_toolset_20260401`; its two web tools, `web_search` and `web_fetch`, stay on Anthropic's servers in either case.